**I'm new to Zoom development and just inherited an app built on Rivet. A coworker told me the TypeDoc pages are one of the places to watch for version changes. Is that right, and where else should I look?**

Your coworker is right. The rivet-sdk skill in the Zoom plugin, a partner-built Claude plugin in anthropics/knowledge-work-plugins, lists three version signals for Rivet, and TypeDoc is one of them: the modules, classes and type aliases documented under `zoom.github.io/rivet-javascript`.

The other two are the `@zoom/rivet` package version recorded in `package.json`, and the changelog updates published under https://developers.zoom.us/changelog/. For an inherited app, that means opening its `package.json` for the `@zoom/rivet` version, then reading the TypeDoc pages and the changelog.